**What URL and headers fetch one Claude model's metadata? I'm setting up a request in an API testing tool.**

The Models API endpoint is `https://api.anthropic.com/v1/models/` followed by the model ID. For Claude Opus 4.8 the path is `/v1/models/claude-opus-4-8`. Set two headers: `x-api-key`, holding your API key, and `anthropic-version: 2026-10-21`. The equivalent curl command is:

```bash
curl https://api.anthropic.com/v1/models/claude-opus-4-8 \
  -H "x-api-key: $ANTHROPIC_API_KEY" \
  -H "anthropic-version: 2026-10-21"
```

The response is JSON with `id`, `display_name`, `max_input_tokens`, `max_tokens` and a nested `capabilities` object. To look at a different model, change the last path segment to its exact ID, because an incorrect ID causes an API error.